**Which request field turns thinking off in the Claude Messages API, and can I add other thinking options next to it?**

The field is `thinking.type`. Set it to `"disabled"` or `"between_tools"`, depending on which one your model accepts. You don't get to choose freely between them: each model accepts one of the two values or neither. Claude Haiku 5.5 takes `"disabled"` and Claude Sonnet 5.5 takes `"between_tools"`, both at `high` effort or lower, while Claude Sonnet 5.6 always thinks.

Other options can't be added. Once `type` holds either value, the `thinking` object takes no other field, so in the Python SDK the whole argument is one of these:

```python
thinking={"type": "disabled"}
```

```python
thinking={"type": "between_tools"}
```

To check a model before sending a request, read `capabilities.thinking.types` from the Models API. A value whose `supported` is `false` returns a 400 error.